**Get Plugin Version with `organization_id`: sometimes 400, sometimes 404. What's the difference?**

On the Claude Plugins API endpoint `GET /v1/organizations/plugins/{plugin_id}/versions/{version}`, the two codes point to different problems with the `organization_id` query parameter.

A 400 means the value is malformed: it is neither an organization UUID nor an `org_`-prefixed ID. Fix the format of what you send.

A 404 concerns the organization that the value names. For a `read:org_audit` or `read:compliance_org_data` key created for all of a parent's linked organizations, you get a 404 when the organization is not a child of the key's parent, or when the Plugins API is not available there. The API is available only to Claude Enterprise organizations without HIPAA readiness enabled. Any other key gets a 404 for naming an organization other than its own.